A data engineer loads his company's Claude activity history into a warehouse, one table per kind of event. For the event logged when someone looks for a parent organization, he added columns for the search text and the results, and they stay empty on every row.

The columns are empty because the Claude Compliance API does not return those details. The activity type `org_parent_search_performed`, listed by `GET /v1/compliance/activities`, records that an organization parent search was performed. Its only fields are `type`, `actor`, `id`, `created_at`, `organization_id` and `organization_uuid`. Of these, `actor` is required and the rest are optional, with the two organization fields also nullable.

```
GET /v1/compliance/activities?activity_types[]=org_parent_search_performed
```

He can drop the extra columns and keep a table with those six fields.